**`MODEL` and `GRADER_MODEL` in the Claude Cookbook agentic search harness**

The Python harness in the June 25, 2026 Claude Cookbook notebook uses two models on the Messages API. `MODEL` is the model under test, which researches and answers each benchmark question, and it is set to `claude-sonnet-5-5`. `GRADER_MODEL` scores those answers and is set to `claude-opus-4-6`. The grader is held fixed on purpose so that scores remain comparable when the tested model changes.

```python
MODEL = "claude-sonnet-5-5"
GRADER_MODEL = "claude-opus-4-6"
```